The Android Reference Map, a file in the partner-built Zoom plugin for Claude in Anthropic's knowledge-work-plugins GitHub repository, singles out five notable API surface areas of the Zoom Meeting SDK for Android:

- Meeting lifecycle and service controllers
- Audio/video/share controllers
- Breakout room and webinar interfaces
- AI Companion / smart summary interfaces
- Raw data helpers and delegates

Two of the areas are described as controllers, two as interfaces, and one as helpers and delegates.